**I'm porting Python Agent SDK code to TypeScript. Isn't the streaming type called `StreamEvent` there too?**

No, the wrapper is named differently in each Claude Agent SDK. With partial messages enabled (`include_partial_messages` in Python, `includePartialMessages` in TypeScript), both SDKs hand you raw Claude API streaming events in the `event` field of a wrapper object. Python calls the wrapper `StreamEvent`, imported from `claude_agent_sdk.types`. TypeScript calls it `SDKPartialAssistantMessage`, and it has `type: 'stream_event'`. So this Python check:

```python
if isinstance(message, StreamEvent):
    event = message.event
```

becomes this in TypeScript:

```typescript
if (message.type === "stream_event") {
  const event = message.event;
}
```